**Grouping Claude work under `summarize_issues` in a Java trace**

A step that summarizes issues can appear in a trace as one OpenTelemetry span, with the Anthropic Java SDK call contained in it. Three methods shape the code: `startSpan()` opens the span, `makeCurrent()` makes it the active one for the `try` block, and `end()` finishes it in `finally`. The SDK call, a session event for instance, replaces the comment.

```java
Span span = tracer.spanBuilder("summarize_issues").startSpan();
try (Scope scope = span.makeCurrent()) {
    /* call */
} finally {
    span.end();
}
```